**Q: I administer our Anthropic organization. Which API call changes our compliance configuration?**

Use Update Compliance Settings, an endpoint of the Claude API on Claude Platform. You send a `POST` to `/v1/organizations/compliance_settings`, and it updates the Compliance Settings resource of your organization. The endpoint appears in the beta part of the API reference.

The body carries a `state` parameter with the value you want, either enabled or disabled. That value decides whether the Compliance API is on and whether organization activity events are captured:

```json
{
  "state": {
    "type": "enabled"
  }
}
```

A successful call answers with HTTP 200 and a `BetaComplianceSettings` object describing the settings.